**Replacing an older design**

Amara's working group has written a new design that fully replaces one adopted earlier for the Model Context Protocol (MCP). She considered adding a sentence in the introduction telling readers to ignore the old document.

MCP's process for Specification Enhancement Proposals (SEPs) has a defined way to record the replacement, and it touches both files. The new SEP carries a `Supersedes:` line in its header. The earlier SEP has its status set to `superseded`, which means that a newer SEP has replaced it.

Amara adds the `Supersedes:` line to the header of the new SEP. The status change on the earlier one is made by the sponsor, the Maintainer or Core Maintainer who is responsible for a SEP's status and labels.